Each time Wen asks Claude Code to run the integration suite for her logistics app, thousands of lines of output land in the chat. She has started running tests in another window and pasting in only the failures by hand.

Subagents remove that manual step. A subagent works in its own context, so when Wen delegates a verbose operation to one, the long output stays there and only a summary returns to the main conversation. Running tests, fetching documentation, and processing log files all suit this approach.

Delegation is not free, because the subagent's own requests still draw on her usage. To spend less on them, she can choose a smaller model for a subagent or run every subagent on one model. For simple subagent tasks, she can specify `model: haiku` in the subagent configuration.